How much of a customer-held Amazon S3 bucket's setup can Anthropic see during a check under Enterprise Frontier Safeguards (EFS) on Claude Platform? It can read the bucket policy, tags, location and Intelligent-Tiering configuration, along with the settings for versioning, lifecycle, encryption, public access block, ownership controls, object lock, request payment, replication, metrics and inventory. It can list objects under `inventory/*` and `safeguards-data/inventory/*`, and call `kms:DescribeKey` on the KMS key that encrypts the bucket. The CloudFormation template gives these permissions to the role used for "Test setup" and later checks, `anthropic-efs-${RoleDigest}-verify`, whose `${RoleDigest}` part the template fills in.